**We're building a little dashboard of who gained or lost access to skills, plugins and projects. What should I be pulling from the compliance feed?**

Pull two activity types from the Claude Compliance API's `GET /v1/compliance/activities`: `role_assignment_granted` for a role on a resource being granted, and `role_assignment_revoked` for one being revoked. They share six descriptive fields. `resource_id` identifies the resource, and `resource_type` gives its kind, such as "chat_project", "skill" or "plugin". `role` is the role itself, for example "skill:viewer" or "plugin:viewer". `target_id`, `target_type` and `target_email` describe the grantee. All six are optional and nullable, so your dashboard has to cope with a missing or `null` value.

```
GET /v1/compliance/activities?activity_types[]=role_assignment_granted&activity_types[]=role_assignment_revoked
```